An unreachable key endpoint or a misconfigured issuer can be caught before any Workload Identity Federation resource exists. While the issuer, service account and federation rule are still uncreated, a dry run tests whether Anthropic is able to retrieve the provider's public key set (JWKS) from the supplied URLs and parse it. Running this test is a choice and not a requirement. In the Claude Console's Connect workload wizard, it is triggered by selecting **Verify issuer**.